The payroll-prep skill, part of Anthropic's Small Business plugin in the GitHub repository anthropics/knowledge-work-plugins, includes a timesheet intake reference. That reference tells Claude to confirm four things before pulling any data: the period start and end, which are inclusive dates; the pay date, meaning when money actually lands; the pay frequency, whether weekly, biweekly, semimonthly or monthly; and who is in the run, whether hourly crew, salaried staff or both.